Each week Rosa, who coordinates a school district's bus fleet, needs the same ridership report, and she would like fewer rounds of back-and-forth to get the SQL. The `/write-query` skill in Anthropic's Data Analyst plugin offers users four tips. Mention the SQL dialect upfront to get the right syntax immediately. Include table names if they are known; otherwise Claude will help find them. Specify whether the query needs to be idempotent, meaning safe to re-run, or is one-time. For recurring queries, mention whether it should be parameterized for date ranges. Rosa's report recurs, so after `/write-query` she would name her database's dialect, list the tables she knows, say whether the query must be safe to re-run, and ask for the date range to be parameterized.